**The OCI address of the Claude Enterprise MCP tunnel chart**

`oci://us-docker.pkg.dev/anthropic-public-registry/charts/tunnel` is where the Helm chart for a Claude Enterprise MCP tunnel lives. Commands that change a running tunnel add a version and a digest to that address:

```text
oci://us-docker.pkg.dev/anthropic-public-registry/charts/tunnel:<chart-version>@<chart-digest>
```

`helm upgrade` takes this reference on a Helm install, filled in with the version and digest that you recorded. `helm template` takes the same form when you render the chart for `kubectl apply` or Kustomize, with the version and digest that you verified.